**I built a few interactive pages with Claude, and my tasks use folders all over my drive. Will an export carry those to my new laptop?**

No on both counts. A Claude Desktop on third-party (3P) export doesn't move live artifacts, the interactive pages you describe. To move them, ask your administrator to copy your data to the new device. The export also leaves out other folders that your projects, tasks, and scheduled tasks in the Claude tab use, as opposed to a qualifying project folder directly inside the **Projects** folder. For those folders you have two options: copy them yourself and choose them again in the app, or ask your administrator to move your data with a copy.